Every night, a theater chain's script resends the complete configuration of each box-office assistant just to refresh one description line. Some requests fail, either for venues that closed or when several jobs hit the same assistant together.

Claude Managed Agents (beta) makes the full resend unnecessary. An agent update preserves omitted fields, so the script can include only what it is changing, and a new version is generated when the configuration changes. In Python:

```python
updated_agent = client.beta.agents.update(
    agent.id,
    description="Answers ticket questions for the downtown venue.",
)
```

Both kinds of failure match rules of the update call. The API rejects updates to archived agents, so if the closed venues' agents were archived, the script should skip them. A request can also fail with a 429 error when too many writes reach one agent at once, which is a reason to keep the jobs from writing to it together.